Assistant prefill is the technique of putting an assistant message last in the input of a Messages request. In the Anthropic C# SDK, that is a trailing `AssistantMessageParam`. The following models do not support it, and a request that tries it returns a 400:

- Fable 5, 5.1 and 5.2
- Mythos 5, 5.1 and 5.2
- Opus 4.6 and later
- Sonnet 4.6 and later
- Claude Haiku 5.5

Structured outputs, set through `OutputConfig.Format`, are the alternative.